`RecordingManager::StartRecording()` belongs to the Windows Zoom Video SDK cloud recording example in the partner-built Zoom plugin in Anthropic's `knowledge-work-plugins` repository. Its first action is to call `CanStartRecording()`, which fetches the recording helper and checks `canStartRecording()`. Only when that check succeeds does it go on to `startCloudRecording()`:

```cpp
bool RecordingManager::StartRecording() {
    if (!CanStartRecording()) {
        return false;
    }
    
    ZoomVideoSDKErrors err = m_recordingHelper->startCloudRecording();
    if (err == ZoomVideoSDKErrors_Success) {
        std::cout << "Cloud recording started" << std::endl;
        return true;
    }
    
    std::cout << "Start recording failed: " << err << std::endl;
    return false;
}
```